A technical publisher has Claude draft entire product manuals from a big specification. Each manual takes several continuations, and the developer sees that later requests cost more than early ones, although the specification never changes.

The cause is a growing prompt. With Resumable Messages, a beta feature of the Claude API (beta header `resumption-2026-10-08`) for resuming a turn, the earlier output that the model sees becomes billed input on the resuming request. That growth can have two effects:

- On some models, the earlier output can trigger long context pricing.
- With prompt caching, it can leave the last cache write outside the lookback window, which causes another cache write.

To explain the rising cost, the developer should check whether the chosen model has long context pricing and review `usage` request by request. An estimate based on the first request alone would miss the added input.